**Capturing a shared screen as raw data on Windows**

Capturing the raw data of a screen share with the Zoom Windows Meeting SDK involves two tasks: coping with dynamic resolution and subscribing to the right data type. The type to subscribe to is `RAW_DATA_TYPE_SHARE`. This guidance appears in zoom-meeting-sdk-windows, a skill of the partner-built Zoom plugin in Anthropic's knowledge-work-plugins GitHub repository, under the guide titled Share Raw Data Capture.